**Streaming thinking summaries with the Claude API**

Streaming thinking summaries is a pattern in which an application shows a summary of Claude's thinking as it arrives and displays the answer afterward. To request summary text, set `display` to `"summarized"` in the `thinking` field, since many models default to `"omitted"` and return no text. Pick blocks by `type` and read the answer from `text` blocks. On Claude Opus 5.6 and Claude Sonnet 5.6, each summary arrives after the reasoning ends, and no request setting changes that, so keep the stream open.